**What actually breaks if I postpone the image rebuilds?**

*Honest question: my lead says stale images are cosmetic and can wait until next sprint. We run self-hosted Claude Managed Agents on Kubernetes with our own sandbox image, and we copy files in and out of sandboxes with the Files API.*

Both of your customizations can break sessions, so the rebuilds belong in the upgrade itself. In a deployment that copies files through the Files API, sandbox pods can't start without the `cma-filesync` image, which you build and push from the new release's archive. An outdated custom sandbox image can leave sessions lacking features or failing to start. Check your Dockerfile against `kubernetes/sandbox/Dockerfile` in the new archive, then rebuild and push it.